What breaks if the commands move in-house? A crowdfunding site's changelog agent leans on two conveniences today: its scripts get a token as an environment variable from a vault, and its skills are found in the project's repository.

Both would stop working. In Claude Managed Agents (beta), environment variable credentials in vaults and repository skill discovery are features of the cloud environment, where Anthropic runs a container for each session. A self-hosted sandbox, in which your own worker program executes the bash and file tools, offers neither.

The loss is narrower than it may sound for skills: your skills carry over in the switch, and only their discovery from a repository is given up. The site should list each script and skill that depends on these two features before creating a `self_hosted` environment, or remain in the cloud environment if tools needn't run on its own infrastructure.